**`sessionRetentionHold`**

`sessionRetentionHold` is a Claude Desktop on third-party (3P) key that covered users whose sessions were to be kept, for example under a legal hold. Claude Desktop stopped reading it on December 17, 2026. The app deletes the idle sessions of the users that the key covered, following the retention periods that are set for them. A deleted session can't be recovered, so a deployment that still uses `sessionRetentionHold` needs to replace it now.